A software engineer at a trading-tools startup works in several places during a week. She prototypes in Claude, edits code in Cursor, and ships an agent written in Python, while a colleague prefers ChatGPT. She wants one supply of market data that works in all of them.

The viaNexus MCP (Model Context Protocol) server is built for that range. It is powered by vAST, which stands for viaNexus Agentic Service Technology, and it appears in the Claude marketplace as viaNexus vAST. viaNexus describes the server as an agent-ready financial data layer built for LLMs (large language models) and autonomous AI agents in Claude, Cursor, ChatGPT and custom Python/TypeScript environments. That list includes her two tools, her colleague's choice and her own Python agent. A client connects through standard MCP protocols, and the listing offers an "Add to Claude" button.